**CREparser Deal Review: what the plugin covers**

CREparser Deal Review is a plugin listed in the Claude marketplace for reviewing the documents behind a commercial real estate deal. Its listing names five kinds of document: rent rolls, T12s, offering memoranda, loans and leases. A rent roll is a property's schedule of tenants and their rents, a T12 is an operating statement for the trailing twelve months, and an offering memorandum is the document that presents a property to prospective buyers. The stated purposes of the review are screening and due diligence.

The listing also makes a claim about traceability. It says that every figure is cited to its source page or cells, meaning that a number in the review points back to the place in the deal documents where it appears.

Two components make up the plugin. The first, Creparser Deals, connects to mcp.creparser.com. The second, deal-review, carries out the review of commercial real estate deal documents with CREparser Deal Review's cre_* tools, the tools whose names begin with `cre_`. Among the tasks listed for deal-review are abstracting leases and loan agreements, reviewing rent rolls and tying them out against leases, and checking T12s. To abstract a lease or a loan agreement is to summarize its key terms, and to tie out a rent roll is to reconcile it with the leases it is supposed to reflect.